Supervising a family law clinic for the first time, an attorney worries that new students will focus on the separation story and forget to ask whether the client is safe or whether a court has already ruled on anything. She checks what Claude for Law School Clinics, the legal-clinic plugin in Anthropic's claude-for-legal repository, provides for these interviews.

The plugin's `/client-intake` skill relies on intake templates, files that hold the questions for one practice area each. The one for her clinic is `family.md`, and it covers relationship, children, safety, existing orders and timeline. Both of her concerns appear there as topics, under safety and existing orders. The templates are populated at cold-start from the professor's intake forms, so she can supply the forms she wants used, and `/client-intake` uses default question sets if she supplies none.